`e2b-dev/e2b-cookbook` is the GitHub repository with E2B's example for the beta SDK toolsets, the browser and computer classes in Anthropic's Python and TypeScript SDKs. The example is at `examples/anthropic-computer-use-orangehrm-js`. Two more partners have code on GitHub. Browser Use keeps a quickstart at `examples/integrations/toolsets-for-claude` in `browser-use/browser-use`, and Browserbase's toolset is the repository `browserbase/claude-cua-toolset`.